# Troubleshooting: commands that fail inside the Claude Code Bash sandbox

Bash sandboxing lets the operating system limit the file writes and network hosts of the shell commands Claude runs in Claude Code. The failures below come from those limits.

## `git config` fails in my own project

```bash
git config user.name "Your Name"
```

This command writes to `.git/config`. A sandboxed write to certain configuration files can fail even inside your working directories. The files include `.claude` settings files, `.mcp.json`, `.git/hooks`, `.git/config`, `.zshrc`, `.vscode`, `.idea`, and most of `~/.claude`. Edit them yourself, outside Claude Code.

## A write fails on a path that isn't in that list

The list above is partial. Run `/sandbox`, open the **Config** tab, and check the **Writes denied** row to see more paths for your session.

## `git commit` fails

Check whether writes to the `.git` folder are blocked. With that block in place, git commands that write, such as `git commit`, fail inside the sandbox. The failure is the expected cost of the block. If you set the block up for a linked worktree, it belongs on the main repository's `.git` folder.

## A database client can't connect to a host I allowed

By default, the operating system blocks a sandboxed command's direct network connections. The command has to connect through a sandbox network proxy on your computer, which checks each host against your allowed and denied domains. Most database drivers ignore the proxy's environment variables, such as `HTTPS_PROXY`. They fail to connect as a result, even to hosts you allow, so adding the host to your allowed domains again won't fix the failure.